Priya has just taken over platform engineering at a logistics company. Before automating anything, she wants a map of the calls that manage the rules for letting outside workloads into her Anthropic organization.

Those rules are federation rules, part of workload identity federation (WIF) in the Claude API's beta organization reference. Every endpoint for them sits under one base path:

```
/v1/organizations/federation_rules
```

Eight operations live there. Five act on the rules themselves: create, list, get, update and archive. The other three act on a rule's workspaces: add one, list them, and remove one. Calls about a single rule append `{federation_rule_id}` to the base path, and the workspace calls append `/workspaces` after that.

All eight need an OAuth access token with the `org:admin` scope, so Priya cannot use an Admin API key for any of them.